The early reachability audit of the Claude Security plugin's attack-surface-analysis skill notes that early reachability is often deliberate and necessary. Early here means reachable before authentication, without victim interaction, or before the state transition that should gate the code. For that reason, intended-early and unintended-early items are separated with recorded evidence, never by assumption. Where the evidence is genuinely ambiguous, the skill tells Claude to classify the item as unknown and ask the user.